`BetaRequestMcpServerUrlDefinition` is an MCP type in the Claude API Java SDK, and `BetaMcpToolset` is another. Each is declared in `com.anthropic.models.beta.messages`. That placement ties them to the beta client path, `client.beta().messages()`, and to the `MessageCreateParams` from the beta package, not the class of the same name in `com.anthropic.models.messages`.

```java
import com.anthropic.models.beta.messages.BetaRequestMcpServerUrlDefinition;
import com.anthropic.models.beta.messages.BetaMcpToolset;
import com.anthropic.models.beta.messages.MessageCreateParams;
```